`migration/cost-log.tsv` receives one timestamped line from the stress-test step (`prompts/03-stress-test.md`) of Anthropic's Claude Code Migration Kit. If the file is absent, it is created with the header `step\ttimestamp\twall_clock_min\ttokens\tsubagents\tmodel`. Values are plain and tab-separated, with no `key=` prefixes, and `unknown` stands in where no real value is available. The prompt's sample row is:

```
3	2026-06-11T14:02Z	21	2035336	35	claude-sonnet-4-6
```

The step's report also closes with an estimated duration for the translation fan-out, in wall-clock and active-attention minutes, derived from the manifest size and the pilot's per-file timings.